**`repository_url` in Validate Plugin Marketplace Repository**

`repository_url` is the required body parameter of Validate Plugin Marketplace Repository, a Plugins API endpoint for Claude Enterprise organizations. It is the `https://` URL of the public github.com repository holding the marketplace, such as `https://github.com/example-org/example-marketplace`. The endpoint returns a 400 when the URL exceeds 2,048 characters, uses another host or scheme, has a port other than 443 or 80, contains credentials, or does not name exactly `owner/repo`. A trailing `.git` or `/` is accepted.